**Q: We keep everything in Notion, though my partner loves Canva. What output choices does the Small Business plugin store, and will it keep asking where to put things?**

In the `## Business context` profile kept by Anthropic's smb-onboard skill, Output preference holds one of "visual artifacts" (the default), "docx", "md", "notion", "canva" or "best for skill". Two follow-up fields depend on that choice, and each is asked once. With "notion", the Notion destination records the parent page or database you name for skill output, asked the first time a skill needs it. With "canva", the Canva brand kit field records the kit's name and id, or "none". That one is asked by Step 4 of the `brand-style` skill or the first time a skill needs it.